Editing a file in the working directory or performing a read-only action usually goes through without a prompt when Claude Code is in auto mode. Expect a prompt when a symlink carries the write outside the directory or when the read targets a network path, and expect no auto-approval for writes to protected paths. In some sessions, ordinary file edits and read-only shell commands also pause for a check and get blocked when flagged. That check is server-side classifier review.